# Troubleshooting: a Claude Tag gateway fails its connection check

**Symptom.** In Claude Tag's **Federated agent access** settings, you try to connect a gateway and the connection check fails. The check presents two tokens in empty `POST` requests: one the gateway should refuse and one, for your **Control subject**, that it should accept.

**Start with reachability.** Claude has to reach the address from the internet over HTTPS. Verify three things before you look at token settings:

- The host name resolves publicly.
- The TLS certificate is valid.
- No VPN stands in front of the gateway.

**Next, look at how the address answers.** The reply must come directly from the address itself. A redirect to another location fails, since the check doesn't follow redirects, and so does any other unexpected status. When the gateway returns 503, test its outbound access: the usual cause is that it can't get to `https://identity.anthropic.com` to fetch the signing keys.

**Confirm that the outside token is refused.** The token whose subject isn't your organization must get 401 or 403.

**Then see whether the gateway refuses everything.** If even the **Control subject** token is rejected, the control subject is usually missing from the gateway's configuration, or the issuer, audience, or key setting is wrong. Compare each of them.

**With Anthropic's sample gateway** (github.com/anthropics/claude-tag-wif-gateway-sample), open `config.yaml` and add the **Control subject** as an entry under `principals`, giving that entry this setting:

```yaml
allowed_services: []
```

Your real organization ID has to appear in that control-subject entry. Once the fix is deployed, run the check again from the **Connect a gateway** dialog.